Cloud sessions gained two repository features in the Claude Code 2.1.282 changelog. A running cloud session that already has a repository can attach another one from a different GitHub owner, such as a fork's upstream, and this includes sessions started from Slack. Separately, when a session's repository is hosted on a Git server other than GitHub, its repository menu offers "Open repository" and "Open compare page" links.